**Rolling out an improved security agent to its lead**

Improving a subagent is a two-part change in Claude Managed Agents (beta). Say a security agent gets a better system prompt. That update changes the security agent's own definition, yet the lead agent that delegates to it stays on the version pinned when the lead's list was last resolved. The second part is an update to the lead agent itself, in which the list of delegates references the newer version. That list is `predefined_agents`, under `subagents` in the lead's `multiagent` block.